A pediatrician leading her first trial is about to write down how the study will handle harm to the children who enroll, and she wonders whether to draft it alone.

The NIH/FDA protocol template in the clinical-trial-protocol skill, part of Anthropic's anthropics/healthcare GitHub repository, suggests getting help. For Section 8.3, Adverse Events and Serious Adverse Events, it says: "Consider developing this section in consultation with the study Medical Monitor." It also names what to weigh: the risks of the study intervention (the drug, biologic or device), the risks of other study procedures, and the characteristics of the study population. Its example of such a characteristic is vulnerable populations such as children, which describes her participants. The subsections of 8.3 are meant to highlight the safety assessments and the aspects of the study proposed to ensure participants' safety.